**Briefing for a stakeholder: what you approve and what you receive from a Claude latency search**

You have been asked to sign off on a measured search, in which many possible latency changes to a Claude API workload are compared on your eval. Your part comes at the beginning and at the end.

**At the beginning** you see a short plan. It names the levers (candidate changes) that are included, and those left out with a reason next to each. It states the budget and the cost limit. It also tells you what will run and in what sequence, how much time it needs, the price expressed as a range, and what you will hold when it finishes. You are asked again only if the plan outgrows what you approved.

**In between**, agreeing the plan having been the first of seven stages, the work continues in a fixed order:

- Second, the current setup is run as a baseline, five decision rules are written down, and the plan is priced with the final re-run held back.
- Third, caching is measured, followed by a joint sweep of model, effort and thinking.
- Fourth, all other changes are measured once each and then tried in combinations.
- Fifth, two results are chosen.
- Sixth, each kept change is removed once.
- Seventh, both results run again in a fresh pass.

**At the end** you receive two options. One is the best setup found without paying more than you pay today; the other is the best found within your cost limit per task. The timings and costs shown for them come from the fresh pass, and the choice is yours.